Shifting every overdue GoHighLevel task to Monday, or passing a colleague's tasks to someone else, means editing dates or owners across many tasks at once. Task text can be changed in the same way, and a single task works too. Users see each old value next to its new one before approving, and only then is the edit applied. The skill that does this is move-tasks, shipped with the Task Manager for GoHighLevel plugin for Claude.